**Q: Say the month-end close turns up a vendor who charged us twice. Does the new forecast from the small-business plugin's close-month skill show how that changed things?**

It is supposed to. When the close surfaces something that moves the forecast, Anthropic's close-month skill tells Claude to call out the delta, meaning the difference, against last month's forecast. The skill gives two examples: a duplicate vendor charge that was removed and a settlement that was finally matched. Your double charge fits the first, once you have confirmed its removal during the close. The instruction belongs to Step 2, where `cash-flow-snapshot` builds the 30/60/90-day forecast on the closed books, and it applies only when the close found something that moves that forecast.